**Someone set up an `aws_sigv4` credential in claude.ai, and now mine conflicts despite different paths. Why?**

An `aws_sigv4` credential is read-only, meaning the Claude Tag API (beta, Claude Enterprise organizations only) can read it but not update or delete it. Read-only credentials get the stricter overlap check. Within a Bundle, adding or updating a credential returns `409` if it covers a host that a read-only credential covers, whatever the paths are.

Against a credential that isn't read-only, the check is narrower: you get `409` when the hosts and path prefixes are exactly the same, in any order. Changing paths therefore avoids a conflict with an editable credential, but not with the read-only one.